**Q: Tool results are sent with `role: "user"`, so they should trigger a pending effort change, right?**

They don't. Under per-message effort, the beta Claude API feature (select models, header `mid-conversation-output-config-2026-07-01`) that changes effort through a `system` message, a new level starts only at a `user` turn with new input. A turn that holds nothing but `tool_result` blocks is not counted as new input.

So when the `system` message is anywhere other than directly after a `user` turn with new input, such as after an `assistant` turn, the change stays pending. Picture an `assistant` turn, then the effort message, then a turn of tool results, then a fresh question from the person. The tool results don't start the new level. The fresh question does, and Claude's reply to it uses the new effort.